**Two insecure lines to avoid in a plugin's MCP setup**

An `http://` server address such as `"url": "http://mcp.example.com/sse"` and a wildcard permission such as `allowed-tools: ["mcp__plugin_api_server__*"]` are both marked as wrong for Claude Code plugins that use Model Context Protocol (MCP) servers. The address should always be an HTTPS or WSS one. The permission list should spell out only the tools that are needed, for instance `mcp__plugin_api_server__read_data`. These rules belong to the security best practices in plugin-dev's mcp-integration skill.